**What access the Get Cost Over Time report needs**

Reading cost history from the legacy Claude Enterprise cost report in the Claude API starts with two requirements: a Claude Enterprise plan for the organization and the `read:analytics` scope on the API key. With both in place, the key travels as a bearer token. In a curl request to `GET /v1/organizations/analytics/cost_report`, the line that does this is:

```bash
-H "Authorization: Bearer $ANTHROPIC_API_KEY"
```

The shell fills in the key from the `ANTHROPIC_API_KEY` variable, producing the `Authorization: Bearer` header. Integrations written from scratch should target `GET /v1/organizations/analytics/cost` in the Usage and Cost Analytics API.